**Q: Hi all! My company just added me to its Claude Team workspace, and I'd love to know what our rules are for using it. Is that a question for Anthropic or for someone at my company?**

Take it to your own organization's administrators. The Team plan is part of Claude for Work, along with the Enterprise plan, and on these accounts the customer organization maintains control over its Users' data. Anthropic only processes that data to provide the service on the customer's behalf, according to its agreement with your company. Since your company is the one in control, its administrators are the people to consult about Claude usage policies.